When Anthropic has verified the identity of a plugin's developer, the Claude marketplace shows the developer tier "Verified" on that plugin's listing. One listing with this tier is for a Model Context Protocol (MCP) server made by Tianqi Tang that runs gene set enrichment analysis using the Enrichr API. That plugin is Enrichr MCP Server.